Protected health information (PHI) figures in one of two requirements for getting Enterprise Frontier Safeguards (EFS, beta) on Claude Models on Google Cloud (Anthropic managed). Anthropic must hold a record that your organization doesn't process PHI, and you must accept the terms. The record rules out HIPAA readiness for the organization. A company with both a Business Associate Agreement (BAA) with Anthropic and Legacy Zero Data Retention (ZDR) should use EFS in a new organization, and shouldn't confirm its current one as PHI-free in the Verification Portal or through its account team.